**Since chat and Cowork are one thing now, I assume Claude remembers everything from both sides?**

Only partly. In unified Claude, where chat and Claude Cowork share one conversation, Claude uses memory from your chats in the tasks it works on for you. Context that memory picked up in earlier chats can therefore inform a multi-step task.

The other direction has a limit. Memory from Cowork tasks that ran only on your computer stays with those tasks. If a new conversation needs background that came up in one of those local tasks, give it to Claude again. Projects follow their own rule: when a project moves from your computer to your Claude account, a copy of its memory goes too, if memory is on.